**I'm new to Claude Managed Agents and a bit nervous about an agent running up costs. Can I put a spending limit on a session from my Rust code?**

Yes, a session accepts a budget, which is a spending cap. In the Rust SDK, where Managed Agents is a beta feature under `client.beta()`, you build a `BetaMonetaryAmount`, wrap it in `BetaManagedAgentsBudget::limit`, and chain `.budget(...)` onto the session parameters:

```rust
use anthropic::types::beta::sessions::{BetaManagedAgentsBudget, SessionCreateParams};
use anthropic::types::beta::{BetaCurrency, BetaMonetaryAmount};

let cap = BetaMonetaryAmount::builder().amount("2500").currency(BetaCurrency::Usd).build();
let params = SessionCreateParams::builder()
    .agent(&agent_id)
    .environment_id(&environment_id)
    .build()
    .budget(BetaManagedAgentsBudget::limit(cap));
let session = client.beta().sessions().create(params).await?;
```

The amount is in cents, so this example caps the session at $25.00. Set it at creation, because a budget can't be added to an existing session.